**A root-level plugin is missing when Claude Code starts in a subdirectory**

Launching Claude Code inside a subdirectory of a repository leaves any plugin in the root's `.claude/skills/` unloaded, even though plain skills and commands are found by looking through parent directories. Plugins get no such upward search; only the `.claude/skills/` of the primary working directory counts. One fix is to relaunch from the repository root. The other, available in v2.1.246 or later, is to relocate the running session to the root with the `/cd` command.